**Claude Mythos Preview among always-on thinking models**

Claude Mythos Preview differs from other models with thinking always on in one respect: it alone accepts extended thinking, the `enabled` type with `budget_tokens`. It still refuses `thinking: {"type": "disabled"}` with a 400 `invalid_request_error` from the Claude API, using its own wording:

```text
"thinking.type.disabled" is not supported for this model. Thinking defaults to adaptive mode when not specified; use "thinking.type.enabled" with "budget_tokens" for extended thinking.
```

As on the other always-on models, the fix is to omit the `thinking` field.